**Q: What style of output does the portfolio-monitoring skill aim for?**

The standard is board-ready. The portfolio-monitoring skill in Anthropic's GitHub repository anthropics/financial-services, within the valuation-reviewer agent plugin, states it this way: "Output should be board-ready — concise, factual, no fluff". Preparing board materials is one of the skill's listed uses, and its summary format opens with an executive summary limited to one paragraph. Board-ready does not remove the need for review: the repository's README says that every output of its agents is staged for human sign-off and that users are responsible for verifying outputs.